The morning after a desktop app update rolled out, a research lab's developers could no longer open sessions on their Linux servers. The lab's sysadmin stocks those servers with Claude's programs by hand, and she had not yet refreshed them.

This follows from `sshHostProgramsPreinstalled`, the device-management key in Claude Desktop on 3P (third-party deployments) that makes the app use preinstalled programs on SSH hosts. While it is on, the app uploads nothing: it takes its helper, and Claude Code unless a host's launcher locates it, only from the root-owned folder `/usr/libexec/claude-desktop-ssh`. Devices cannot connect to a host that lacks the programs for the release they run.

The order of work matters. She should hold app updates, put the new release's programs into `/usr/libexec/claude-desktop-ssh` on the SSH hosts, and only then let devices update.